# Design note: what application code owns around `tool_runner`

The Anthropic Python SDK's beta `tool_runner` drives a tool-use exchange: it executes a tool when Claude asks, returns the result, and stops when Claude answers or `max_iterations` is reached. In the Claude Cookbook zoom-tool recipe (November 22, 2025), the tool is `zoom`, which magnifies an image region. Two responsibilities stay with the application.

## The coordinate contract

The `zoom` tool accepts absolute pixel coordinates, so Claude and the application must mean the same pixels. The application resizes each image before sending it, using the `resized_size()` reference implementation, so that Claude's coordinates map 1:1 onto the image the application holds. The prompt states the dimensions and says that the origin is the top-left corner.

## Continuity across server pauses

The API can pause a very long turn and report `stop_reason == "pause_turn"`. At the time of the recipe, the runner did not yet pick these turns up again. The design therefore wraps it in a bounded outer loop that replays the transcript into a new runner:

```python
for _reentry in range(5):
    runner = client.beta.messages.tool_runner(
        model=model,
        max_tokens=8192,
        tools=[zoom],
        messages=messages,
        max_iterations=20,
    )
    final = runner.until_done()
    if final.stop_reason != "pause_turn":
        break
    snapshot = {}
    runner.set_messages_params(lambda params, _out=snapshot: (_out.update(params), params)[1])
    messages = [*snapshot["messages"], {"role": "assistant", "content": final.content}]
```

The lambda given to `set_messages_params` copies the runner's current parameters into `snapshot` and hands them back unchanged, which makes it a way to read the transcript. The paused assistant content goes on the end as an `assistant` message, and the next pass continues from that point. Re-entries are capped at 5, and each runner is capped at 20 iterations.